A team starting a new Claude API integration should follow Anthropic's advice and use the most recent API version wherever it can. Three versions have been released: the initial one was `2023-01-01`, the second was `2023-06-01`, and the latest is `2026-10-21`. The choice goes in the `anthropic-version` request header, so the recommended value is `2026-10-21`, except for Claude models earlier than Claude 4.7 on Amazon Bedrock, which keep their current version.